# Decision guide: Pinecone settings for a Claude RAG knowledge base

Before a retrieval-augmented Claude agent can search documents, its vector index needs a few settings. This guide lists them with the values chosen in the Claude Cookbook tutorial "Claude RAG agents with LangChain v1", published March 14, 2024, which is written in Python against pinecone-client 3.1.0 and embeds text with Voyage AI's `voyage-2` model.

**How do you connect?** Import the `Pinecone` class and pass it your Pinecone API key, which is separate from the Claude and Voyage AI keys that the tutorial also requires.

```python
from pinecone import Pinecone
pc = Pinecone(api_key=PINECONE_API_KEY)
```

**Where does the index run?** That choice lives in the index specification, an object that names the cloud provider and region for deployment. The tutorial picks AWS and `us-west-2`. Building the object does not finish the job, because it still has to be passed to index creation.

```python
from pinecone import ServerlessSpec
spec = ServerlessSpec(cloud="aws", region="us-west-2")
```

**Which metric?** Let the embedding model decide, since the index's metric has to be compatible with it. For `voyage-2` there are two valid answers.

| Metric | Compatible with `voyage-2` | Used in the tutorial |
|---|---|---|
| cosine | yes | no |
| dotproduct | yes | yes |

**Where do the choices meet?** The client, specification and metric all come together in one call, where `index_name` is `"claude-3-rag"` and `vec` holds a sample embedding whose length supplies the dimension.

```python
pc.create_index(index_name, dimension=len(vec[0]), metric="dotproduct", spec=spec)
```